**New to Claude Managed Agents here. If I start a session and go to lunch before replying, am I paying for that whole hour?**

Only if the session's status is `running` during that time. Session runtime costs $0.08 USD per session-hour, is measured to the millisecond, and accrues solely in the `running` status. A session waiting for your next message or for a tool confirmation is `idle`, and `idle` time isn't counted. Neither is time spent `rescheduling` or `terminated`.

So 30 minutes of `running` plus an hour of `idle` costs $0.04 USD in runtime, plus tokens. One caveat: a session with async tools stays `running` while other work continues. On Amazon Bedrock, AWS bills sessions and this rate doesn't apply.